**Which source paths in a marketplace entry will Claude Code refuse?**

Claude Code won't install or load a plugin when its marketplace entry declares a source path that can't be resolved to a location inside the marketplace's own directory. The refusal covers:

- A path that is absolute, climbs out of the marketplace with `..`, or is spelled like a network path.
- On macOS and Linux, a path with a backslash anywhere after the leading `./`.
- An entry in a marketplace fetched from a remote source, such as git or a URL, that reaches its target through a symlink resolving outside the marketplace directory.
- A relative entry in a marketplace added from a direct URL to its `marketplace.json`, since only that file is downloaded.